A Java developer provisioning a workspace for a new real estate listing writer makes two calls: one to create it and one to link the company's Google Cloud Storage bucket. A retry loop resends any call that returns an error.

One call is enough with the Admin API for Enterprise Frontier Safeguards (EFS, beta). A Create Workspace request accepts the same `inference_data_privacy` settings as an attach: `safeguards_storage` of type `external` with the bucket's `external_storage_id`, and `human_review` of type `disabled`. The name is `inferenceDataPrivacy` in Java and PHP, and `InferenceDataPrivacy` in C# and Go. The new workspace has the customer-owned bucket attached and uses EFS, even if the organization has Legacy Zero Data Retention (ZDR).

The retry loop needs an exception. A `workspace_created_incomplete` response means the workspace exists, so the request must not be sent again.